**Where an MCP client finds its subscription position**

Resuming after a disconnect depends on knowing how far a subscription has progressed, and the Model Context Protocol (MCP) Events extension (SEP-3415, Final, created 2026-10-05) reports that position differently by delivery mode. A polling client reads it from the top level of the `events/poll` response. Push and webhook clients read it from the individual event, where it marks the position after that event. Event types without replay support give `null` in place of a string. On the `EventOccurrence` object, this optional field is called `cursor`.